Claude Academy's "AI Fluency for K-12 Educators" course holds that AI accelerates a teacher's work but does not replace expertise. The point is one of the key takeaways of its lesson "Creating high quality AI outputs in your teaching practice," which covers drafting differentiated instructional materials with AI and evaluating them. In the course's view, the teacher is still the decision-maker.